Charts are not required on a custom hillclimb results page, the HTML page produced in addition to `report.html` while a Claude app is improved in rounds against an eval. The variants table and the per-case table are the expected content, and a page with no chart at all is complete. If a chart is included, its content is limited: it plots what was tried in each round, in the order the rounds ran, and nothing beyond that.